To get a newsletter, announcement or offer email into GoHighLevel as a draft campaign, the subject lines, preview text and body need writing first. In MakeBox's Email Marketing for GoHighLevel plugin, one skill writes those parts, displays the result the way it would appear in an inbox, and saves the draft only after approval. That skill is `write-email-campaign`.